How can you tell from an error that someone altered your bucket's default key since activation? For customer-owned storage on Google Cloud Storage in Enterprise Frontier Safeguards (beta), look at the response to the Admin API attach request. The status is 400. In the body, `error.details.error_code` holds `storage_verification_failed`, and the list in `error.details.failed_checks` includes the check named `encryption`.